**`gha-creds-*.json` in `.gitignore` for Claude Code GitHub Actions**

`gha-creds-*.json` is the pattern to add to `.gitignore` when a Claude Code GitHub Actions workflow runs through Google Cloud's Agent Platform. The workflow's `google-github-actions/auth` step, which signs in to Google Cloud, writes a credentials file into the checkout, and this pattern keeps that file out of commits. The line belongs in the `.gitignore` file on each branch that Claude commits to.

```
gha-creds-*.json
```